**Troubleshooting Git in self-hosted Claude Managed Agents sessions**

These entries cover sessions on a self-hosted Claude Managed Agents server that start with a Git repository cloned in the sandbox.

**The log says the push was fine, but the branch lacks the commits.**
The server writes a `git push ref` log line for pushes, and its `outcome` can read `ok` even when the Git host rejected the push. Inspect the branch on the host itself, and count the work as saved only once you see it there.

**The agent's first push was refused.**
The agent may have chosen a branch outside `git.allowed_push_refs`, the list of pushable branches in the settings file. The server reveals the allowed branches to the agent only after such a refusal. Name the branch in your prompt to avoid the failed attempt.

**The agent is working from old code.**
Your server never refreshes a session's clone. Commits that arrived later stay out of the sandbox until you tell the agent to fetch them.

**A tag push, a branch deletion, or a Git LFS operation fails.**
None of these is available to agents, and neither is SSH.

**An internal host is listed in `git.allowed_hostnames` but cannot be used.**
Check name resolution and certificates. A hostname that resolves to a private address must also appear in `git.private_hostnames`, without a port, provided you control its DNS records. Where the records belong to someone else, switch to the host's IP address in `git.allowed_hostnames` and in repository URLs. If the host's certificate comes from a private certificate authority, trust that authority. Apply the change afterward.